Not every tool a person needs has its own listing in the connectors directory that Anthropic maintains for Claude. A missing entry does not always rule out a connection, because the user may be able to find a connector or build one and add it to Claude. A connector added this way is a custom connector. As with Skills, users should check where a connector comes from and install only those from sources they trust.